**`InitSDK` returns `SDKERR_INTERNAL_ERROR` on Windows**

`SDKERR_INTERNAL_ERROR` from `InitSDK` in the Zoom Meeting SDK for Windows is caused by invalid SDK initialization parameters or missing DLLs. The Zoom plugin's Windows reference in Anthropic's knowledge-work-plugins repository gives three steps:

1. Ensure all SDK DLLs are in the same directory as the .exe.
2. Check that the values in `InitParam`, the initialization parameter structure, are valid.
3. Ensure its `strWebDomain` field is "https://zoom.us".